The `use` key on a rule in a Claude Approvals policy file (`.claude/approvals.yml`) copies a map from a local, a value named under `locals`. It copies seven keys: `verdict`, `override`, `if`, `paths`, `reuse`, `advisory`, and `findings`. Anything that the rule sets for itself wins over the copy, but the granularity varies. Inside `verdict`, `findings`, and a `reuse` map, the rule's values replace the copied ones key by key. For any other key, such as `paths` or `override`, the rule's value replaces the copied value as a whole.